An empty `page.data` from this Python lookup leaves the developer without an `slch_` ID to update:

```python
client = anthropic.Anthropic()

page = client.beta.organization.claude_tag.slack_channels.list(
    slack_workspace_id="T01ABCD2EFG",
    slack_channel_id="C05HJKL6MNP",
)
```

What to do next depends on the Slack deployment. Within a Slack Enterprise Grid, start by searching for the channel under the Grid's ID. If that finds nothing, or there is no Grid, the remedy in the Claude Tag API (beta, Claude Enterprise only) is to set up the channel, which assigns the ID.